**Q: We run the Claude Office add-ins on Vertex AI, yet I see traffic to `pivot.claude.ai`. Doesn't that mean our prompts are passing through Anthropic?**

No. In all configurations of Claude's Office add-ins, prompts and responses travel only to the inference provider you chose, which for you is Vertex AI. Domains that point to Anthropic, such as `pivot.claude.ai`, serve the add-in's interface, feature configuration, and operational telemetry. They do not carry prompt or response content.

Two features are exceptions that send content through `pivot.claude.ai`: dictation sends the user's audio, and icon search in PowerPoint sends search words. Both are available only when users sign in with a Claude account and inference goes to `api.anthropic.com`, so neither is available on a Vertex AI deployment like yours.